**Choosing when a stronger model works in Claude Code**

To have a stronger model handle everything from your next request on, switch to it with `/model`. For one whole piece of delegated work, use a subagent with `model` set, started by you or by Claude's delegation. If planning is the part that needs more capability, entering plan mode with `opusplan` runs the stronger model there, within `opusplan` limits, and Sonnet then executes. For input only at decision points mid-task, requested by Claude when it wants guidance, Claude Code has the advisor tool, which is deprecated.